**Do I lose file uploads for agents if I go through Google Cloud?**

*A colleague told me that cloud platforms only get file references in plain message requests, and that agent sessions can't touch uploads. We're planning on Claude Models on Google Cloud (Anthropic managed). Is that right?*

That doesn't hold for your platform. Claude Models on Google Cloud (Anthropic managed) offers the Files API with Managed Agents as well as with the Messages API, and both are available on all models. The Files API is the feature that stores an upload and gives you a `file_id` for reuse. A Managed Agents session can have those uploads mounted read-only in its sandbox, and whatever the agent writes to `/mnt/session/outputs/` can be downloaded with the Files API.